After a regeneration of the Anthropic SDK for Rust, a maintainer sees a new field on a streaming event. She worries that it will show up in the event but be missing from the final assembled message, with no error to warn anyone.

The Claude SDKs' shared rules, in the CLAUDE.md of anthropics/anthropic-sdk-rust, describe this risk. The stream accumulators, which build a message out of stream events, copy the `message_delta` fields by hand, and a missed field is dropped quietly. That list of fields therefore needs a tripwire test, one meant to catch a field that has been left out. When codegen adds a field, the order of work is fixed: handle it for stable and for beta, then update the tripwire. The maintainer edits both accumulators first and changes the test last.